Picture a Claude API call that stalls midway through a task. A clock shown to the model does nothing here, because no mechanism enforces it. Now picture a timeout firing on a model that never knew time was short: the task ends and no answer is delivered. Each failure is covered by the other kind of limit, which is why signals (visible, unenforced counts) and stops (enforced limits hidden from the model) work best together.